**The init container during a stopped-proxy check**

The init container of a new Kubernetes runner pod fails first when Claude Code's self-hosted Agent Proxy (public beta) is stopped. For a new pod, then, read the result of the check that sessions need the proxy from pod status:

```bash
kubectl -n claude-runners get pods
```

The check passes when this shows `Init:Error` or `Init:CrashLoopBackOff` and the session doesn't start. Run it only while no other runner uses the proxy, since an outage can interrupt running sessions, and start the proxy again afterward.